A half-written rotation occurs when Claude Code re-reads its mTLS (mutual TLS) client certificate and key while those files are still being replaced. An example is reading a certificate and a key that don't match each other. In that situation Claude Code keeps the previous pair and re-reads the files on the next failure.